An engineer at a fitness-coaching app saved a credential in his terminal one morning and ran a script that connects Claude workspaces to the company's Amazon S3 bucket. It worked. When he reran it later with nothing changed, the requests came back with a 401 error.

The script calls the Admin API for customer-owned storage, the Enterprise Frontier Safeguards (EFS, in beta) feature that keeps a workspace's Sealed Safety Data in the customer's own bucket. Every one of those requests needs an access token with the `org:admin` scope, and the account that the token belongs to must have the admin role.

That token is short-lived, which fits his symptom. The response to a 401 error is to get a new token. He then sets `ANTHROPIC_AUTH_TOKEN` to the new value and runs the script again, using a token from an admin account as before.